JIT (just-in-time) provisioning is the option that Claude Team plans can use when they set up single sign-on with OneLogin. SCIM provisioning is available only on Enterprise plans and eligible Console organizations, so it is not open to a Team plan. An Owner or Primary Owner configuring OneLogin for a Team plan skips the SCIM step in the Provisioning tab and carries on with assigning people to the Claude app.